Granted, a plugin for Claude aimed at grant discovery, supports research on funders as well as searches for grants. Its listing in the Claude marketplace states that users can research 133,000 US foundations. For that research, the listing names two kinds of information: IRS 990 financials and the foundations' key officers.